A game studio's dialogue tool relies on a Claude beta that Anthropic opened only to selected organizations, and the studio's existing organization was one of them. The team plans to move billing to Google Cloud and assumes that everything agreed for the old account follows automatically.

That assumption fails on Claude Models on Google Cloud (Anthropic managed), the Claude API that Anthropic operates and customers reach through a Google Cloud project. Setup there creates a new Anthropic organization, separate from the studio's existing one. A beta limited to selected organizations needs the same access granted on the new organization, so the studio obtains it before switching the dialogue tool over.

A second arrangement behaves the same way. If an organization has a Zero Data Retention arrangement, it doesn't carry over to the new organization either. Both items belong on a migration checklist alongside workspaces and Console settings, which also stay behind.